Every time Marcus, a mobile app contractor, started a remote coding session, he pasted the same opening message: install these packages, set these variables, and try to reach this package server. It felt like something he should only have to say once.

Claude Code has a place for this: cloud environments. A cloud environment is the saved configuration that every cloud session runs in, and it is where network access, environment variables, and setup scripts are configured. If Marcus has no environment yet, onboarding can set up a **Default** environment with **Limited** network access.

He moves the package installation into a setup script, defines his variables in the environment, and adjusts network access there. One constraint applies to the script: it is cached only when it finishes in roughly five minutes. In the Desktop app, he picks the environment under **Cloud** in the environment selector when starting a session.